**I use a Claude Code mod whose button hotkeys work great in the terminal. In the VS Code extension the same buttons are drawn, yet the keys do nothing. Is there a setting I missed?**

You haven't missed anything: mod buttons have no hotkeys in the Claude Code VS Code extension. A `hotkey` that presses the button in the terminal won't press it there. You have two ways to activate the button in the extension. Click it with the mouse, or press Enter on it once the button has focus.